**Turning away a version the server has never seen**

Noor runs a Model Context Protocol (MCP) server that supports an Experimental extension. To guess whether a client was built against an older or newer design, she inspects which fields show up in its data. The heuristic fails each time the extension changes.

The extension's `revision` setting is the better tool, where the extension has one. Under SEP-3392, "Extension Lifecycle" (created 2026-09-25, Final), that setting lets a peer refuse an extension revision it does not know. Noor's server can decline an unfamiliar revision instead of misparsing its data.

This matters because Experimental and Beta extensions may make breaking changes under a single identifier, so successful negotiation does not show that both sides match. Two limits apply. The protection exists only where the `revision` setting is present, and implementations MUST still validate extension data under SEP-2133.